**Avoiding a 2-year wait for an answer**

Validating that a new cell type exists might take 2 years, and a rougher check can deliver most of the needed answer sooner. Existing markers can serve as a proxy, a simpler model system can be tried first, and computational predictions can raise confidence in the assumption. Looking for such a quick, crude test is the strategy that the risk assessment skill in Anthropic's Bio-Research plugin calls "Move High-Risk Tests Earlier".